During long shifts on a warehouse floor, a forklift operator tries to track how much water he drinks. Claude already made him a tracking panel for his iPhone's main screen, but finding it each time is a nuisance.

A December 21 update to the Claude changelog entry on Home Screen widgets, first published December 14, 2026, addressed this. It announced that on iPhone and iPad, users could add a widget made by Claude to the Lock Screen and run its main action, like logging a glass of water, from three places: Control Center, a Lock Screen button, or the Action button. He can pick whichever is easiest to reach. The update names only iPhone and iPad. The widgets are in beta in the Claude app on iOS 26.4 and later for Pro, Max, and Ultra plans.